# What a configuration profile does to Claude Desktop in Claude for Government

A fresh install of Claude Desktop connects to claude.ai. An agency points it at Claude for Government by pushing a configuration profile from a device management system such as Intune, Configuration Manager, or Jamf. The profile carries `bootstrapUrl`, the address at which the app reaches Claude for Government.

Sequence matters. Wherever possible, the profile should be on the device before the app is. A user who opens Claude Desktop for the first time on such a device arrives straight at the Claude for Government sign-in screen and has no chance to sign in to claude.ai by mistake. Managed configuration is read at launch, so a running app does not pick up an edited profile. The user has to quit Claude Desktop completely, including from the menu bar or system tray, and open it again.

A device counts as managed as soon as its profile sets `bootstrapUrl`, `disableDeploymentModeChooser`, or any other key apart from the few that Claude Desktop exempts. Two things follow: the app's built-in configuration window turns read-only, and any configuration saved in that window is ignored. Developer mode offers no way around this. With it turned on, a user can look at the connection in the window but still cannot edit it.

A team that needs a different connection therefore has to be handled by the administrator. One option is to scope a separate profile to that team's devices in the management system. The other is to give those devices no profile and follow the single-machine path, in which an administrator installs the app and enters the bootstrap address in the configuration window. On a device set up that way, the user can still sign in to claude.ai. Removing a profile hands the device back to local control.